**MCP Inspector Web client**

The Web client of the MCP Inspector, the tool for testing and debugging Model Context Protocol (MCP) servers, is a full graphical inspector that runs in the browser. It is the default mode and the richest of the Inspector's three surfaces (Web, CLI and TUI). It can start already aimed at a local stdio server, given as the command that launches that server, or it can start with no target, in which case servers are added from the UI.

```bash
# Launch the web UI and connect to a local stdio server
npx @modelcontextprotocol/inspector node path/to/server/index.js

# Launch with no target and add servers from the UI
npx @modelcontextprotocol/inspector
```